`/claude-api managed-agents-onboard` is a command for Claude Code that has Claude Code set up an agent for you in Claude Managed Agents. Managed Agents is a beta feature for creating autonomous agents, where an agent consists of a model, system prompt, tools, MCP servers and skills. The command is entered as follows:

```text
/claude-api managed-agents-onboard
```